# Design note: a wrapper around Delete Invite

This note describes a small internal function, `remove_invite(invite_id)`, that lets an admin tool withdraw organization invites through the Claude API. It wraps Delete Invite, an endpoint in the beta organization group whose purpose is deleting an invite that is still pending.

**Input.** The function takes one string argument and inserts it into the URL, since `invite_id` is the endpoint's only path parameter. The request is an HTTP DELETE to `https://api.anthropic.com/v1/organizations/invites/{invite_id}`.

**Headers.** `anthropic-version` is optional for this endpoint and takes a string. The wrapper sends it explicitly, with the value `2026-10-21` that the reference example uses.

**Success value.** The function returns `invite_id` from the response object. It ignores `id`, which duplicates that value in every response and is deprecated.

**Failure handling.** Two groups of errors are covered:

1. The endpoint's own error, `sandbox_egress_restricted`, arrives with HTTP status 403. The wrapper identifies it by reading `error.details.error_code` from the response body and surfaces that code to the caller.
2. The general HTTP errors, which any Claude API method can return, go through the tool's shared error path.

Keeping the groups apart lets a caller see whether a failure was the code specific to Delete Invite or a general one.